A student who is strong at combinatorics keeps scoring zero on problems with triangles and circles. He reaches for induction, looks for a preserved quantity, picks the largest object, and none of it connects.

According to the solver heuristics in Anthropic's math-olympiad plugin (solver_heuristics.md), the standard moves of induction, invariants and extremal choices are "often wrong-shaped for olympiad geometry" and don't fit circles, circumcenters and orthocenters. The file names six replacements: coordinate bash (placing the figure in coordinates and grinding out the algebra), an auxiliary point not given in the problem, power of a point, spiral similarity or rotation, inversion, and angle chasing. On auxiliary points, it suggests a reflection, the foot of a perpendicular or a second intersection, and says the key construction is often finding the right extra point.